When a Claude Managed Agents deployment (a configured instance of an agent) should move to its agent's latest version, pass only the agent's ID string in an update, and the deployment is re-pinned to that version. When a particular version is wanted instead, pass an object that specifies both the id and the version. Leaving the field out keeps the current agent, and there is no way to clear it. The field in question is `agent`, in the body of the beta Update Deployment request, `POST /v1/deployments/{deployment_id}`.